A wedding photographer named Anika once used a tool that entered the same client consultation in her records twice. She had to work out whether she had really met the couple two times. Now she wonders how a scheduled update would know which meetings it has already handled.

In Anthropic's small-business plugin, the crm-autopilot skill has a standing mode, a scheduled sweep that pulls mail, completed calendar events and call transcripts into the CRM. Its instructions tell Claude to record the timestamp of each run so that the next sweep knows where to start. Each run then pulls everything since the last run.

The skill gives its reason directly: re-logging the same meeting twice is a visible error, and it clutters the record the owner relies on. For Anika, a consultation logged on one Monday falls before the starting point of the following sweep.